**Why doesn't fallback do anything on Claude Haiku 5.5?**

*New to this. I set `fallbacks: "default"` on Claude Haiku 5.5 and the refusal came back anyway. Then I tried a list of models and got a 400. What am I doing wrong?*

Both results are expected. Claude Haiku 5.5 has no permitted fallback models, so it offers neither server-side fallback (the API retrying on another model for you) nor fallback credit. With `fallbacks: "default"`, a request that Haiku 5.5 declines simply remains declined, and supplying a list produces a 400 error. You can still send your own retry to another model, since a retry with no credit token can go anywhere. Budget for it, though: that retry pays the full price of writing the fallback model's cache.